A board member at a mid-sized company has two questions before approving more AI projects: who answers for the results, and must every team build its own tool from nothing? Morgan Stanley's approach, described by Anthropic on December 18, 2026, speaks to both. The firm uses Claude-powered agents in its finance function and in Morgan Stanley Fund Services, which provides back-office operations for hedge funds. Across both businesses, Morgan Stanley professionals remain accountable for oversight, controls, and outcomes. On the second question, Anthropic's article said that shared technology, testing, and monitoring will let teams build on existing agents rather than start from scratch each time. That benefit was stated as something still to come.